**Reading the log line `environment key is within 30 days of expiry`**

This text opens a warning written by the server in self-hosted Claude Managed Agents:

```text
environment key is within 30 days of expiry
```

It reports that the request arrived with an environment key in the last 30 of its 365 valid days. The server doesn't log it once and stop. Each request made with that key produces the warning, so a process that polls the server causes it to appear many times. Renew or replace the key before it expires.